**Which tools handle cloud builds for Expo apps**

Starting a cloud build, cancelling it, inspecting it, reading its logs and sending the app to a store are tasks an agent can perform, the last one only with an Apple or Google developer account connected on expo.dev. Six tools are listed for build work: `build_cancel`, `build_info`, `build_list`, `build_logs`, `build_run` and `build_submit`. All six are part of the Expo connector on the Claude marketplace.